**Getting log data without waiting for an engineer**

Waiting for an engineer to locate the right file used to be part of an auditor's work when log records were needed at one of South Africa's largest banks by client volume. That step has been removed, because auditors now put their queries to the log systems directly, using Claude. The bank is Capitec, and the change is reported in Anthropic's customer story about Capitec's adoption of Claude across its business.